**I've written code by hand for years. What does Anthropic expect my job to turn into?**

Anthropic's 2026 Agentic Coding Trends Report predicted a move from writing to orchestrating. Engineers who wrote every line of code only a few years earlier would, in its forecast, increasingly direct long-running systems of agents, meaning groups of AI agents that keep working over extended stretches. Those systems would take care of implementation details, and the engineers would use the freed attention for architecture and strategy. Anthropic offered this as one of its predictions for 2026 and described its forecasts as a framework for thinking about the year, not as guarantees.